After a power cut took down its alert receiver overnight, a pharmacy-inventory vendor needs to know whether any of its encryption keys had trouble while nobody was listening.

The vendor gets key alerts through organization webhooks, in beta on the Claude API. Encryption key events report that your key management service (KMS) keeps refusing one of your customer-managed encryption keys, or that the key works again. Anthropic drops events whose delivery attempts all fail, without telling you, so the answer has to come from the keys themselves.

First confirm that the endpoint's `state` is `enabled`. Then list the organization's keys and validate each one. For a key with no received event, a `success` result ends the check, with one exception: if Messages API requests are failing, the key needs more checking despite the `success`.